**What makes Claude Code "agentic" and not just a chatbot in a terminal?**

Tools. Without them, Claude can only respond with text. With the tools that Claude Code provides, Claude can act: it reads your code, edits files, runs commands, searches the web, and interacts with external services.

Tools also bring information back. Every tool use returns something, such as a file's contents or a command's output, and that result feeds into the agentic loop, the cycle of gathering context, taking action and verifying results. Claude uses the returned information to make its next decision, which is how one action leads to the next.